**Google Cloud, Anthropic managed: what URL and auth do I use to list Workspaces?**

Send the List Workspaces request to `claude.googleapis.com` and authenticate with an access token from gcloud:

```bash
curl https://claude.googleapis.com/v1/projects/$ANTHROPIC_GOOGLE_CLOUD_PROJECT/locations/global/claudeOrganization/invoke/v1/organizations/workspaces \
    -H 'anthropic-version: 2026-10-21' \
    -H "Authorization: Bearer $(gcloud auth application-default print-access-token)"
```

The URL has two parts. The prefix names your project through `$ANTHROPIC_GOOGLE_CLOUD_PROJECT` and continues with `locations/global/claudeOrganization/invoke`. After that comes the Claude API path for the endpoint, `/v1/organizations/workspaces`. The bearer token is the output of `gcloud auth application-default print-access-token`, which the shell substitutes into the `Authorization` header when the command runs. The request also sends `anthropic-version: 2026-10-21`.